Code that records basic metadata for each chat completion can keep doing so after an OpenAI SDK client is pointed at the Claude API (`https://api.anthropic.com/v1/`). Suppose a test harness compares Claude models and stores the root-level values of every response next to its text. Anthropic's OpenAI compatibility layer has full support for four such values, namely `model`, `created`, `object` and `id`, so the harness can read them under their usual OpenAI names.